**Q: I need an allowlist of model IDs for a feature flag that enables Resumable Messages. What goes in it?**

Fourteen IDs. The feature, which lets a paused turn be resumed, is in beta and uses the beta header `resumption-2026-10-08`.

```text
claude-haiku-5-5
claude-sonnet-5
claude-sonnet-5-5
claude-sonnet-5-6
claude-opus-4-8
claude-opus-5
claude-opus-5-5
claude-opus-5-6
claude-fable-5
claude-fable-5-1
claude-fable-5-2
claude-mythos-5
claude-mythos-5-1
claude-mythos-5-2
```

By family, that is one Haiku model, three Sonnet models, four Opus models, three Fable models, and three Mythos models. `claude-opus-4-8` is the only supported ID that isn't a version 5 model, and `claude-haiku-5-5` is the only Haiku entry. Match on the exact IDs instead of on a family name.